Mei sells a PHP helpdesk plugin, and her customers buy Claude through different cloud providers. One uses Amazon Bedrock, another uses Foundry and a third uses Vertex. She has been keeping three hand-written connectors next to version 0.5.0 of the Anthropic PHP SDK (anthropic-sdk-php).

Those connectors can give way to the SDK's own provider clients. Version 0.6.0, released on 2026-02-19, added a Bedrock client, a Foundry client and a Vertex client in a single release. Mei sets 0.6.0 as the plugin's minimum version and uses the client that matches each customer's provider. Some provider options came later: API key authentication for Bedrock arrived in 0.9.0 (2026-04-01), and support for the Vertex US multi-region endpoint arrived in 0.10.0 (2026-04-07).